An occasional wrong figure in reply to a prompt that requests just a number can result from skipped calculation steps. On Claude Platform, this happens with Claude Opus 5.6 when adaptive thinking runs at `medium` or `low` effort, the two levels at which the model thinks least readily. Having the model work through the calculation prevents the error.